# Design note: where a product uses Claude fast mode

**Context.** A coding assistant has an interactive refactoring feature and a nightly job that summarizes repositories through the Batch API. The team wants quicker output and is evaluating fast mode, enabled with `speed: "fast"` in the Claude Messages API, which offers up to 2.5x higher output tokens per second at premium prices.

**Scope.** Only the interactive feature adopts fast mode. The nightly job cannot, since fast mode is not available with the Batch API. Capacity planning must also respect that fast mode is not available with a Priority Tier commitment.

**Model costs.** In USD per million tokens, Claude Opus 5.5 costs $8 for input and $40 for output in fast mode. Claude Opus 5.6 is listed at the same $8 and $40; its fast mode is offered on Claude Models on Google Cloud (Anthropic managed and Google managed). Claude Opus 5, in research preview, costs $10 and $50. Claude Fable 5.2 and Claude Mythos 5.2 each cost $16 and $80. The team selects Claude Opus 5.5 on the Claude API.

**Large prompts.** Some refactoring requests exceed 200k input tokens. The fast mode multiplier on standard rates holds across the whole context window, so those requests are priced the same way.

**Stacked multipliers.** The feature caches its prompts, and prompt caching multipliers are applied on top of the fast mode price. The data residency multiplier stacks in the same manner wherever it applies.

**Platform caveat.** Should traffic move to Claude Models on Google Cloud (Google managed), both model choice and budget need revisiting. Claude Opus 5.5 fast mode is not listed for that platform, and Google Cloud sets the fast mode prices there.

**Monitoring.** Organization-wide fast mode usage and costs are tracked through the Usage and Cost Analytics API.